A seed bank wants one job to give each of 5,000 plant records its own agent, with 300 working at a time. Its self-hosted Claude Managed Agents server uses `store.backend: memory`, and both numbers are out of reach there. The ceilings on dynamic workflow limits depend on the store backend:

| Setting | Maximum with `memory` | Maximum with `postgres` |
| --- | --- | --- |
| `workflows.max_agents_per_run` | `2000` | `10000` |
| `workflows.max_live_threads_per_run` | `128` | `2000` |
| `workflows.max_live_threads` | `128` | `2000` |

All three have a minimum of `1`. The first counts agents started by a run in total, the second counts a run's agents at once, and the third counts agents at once across one session's runs.

With `store.backend: postgres`, the seed bank can set `5000` for the total and `300` for both simultaneous limits.